**Is there a way to store an image once and reuse it with Claude?**

*My Python service sends the same big picture in lots of Claude API requests. Can I upload it a single time and just refer to it afterward?*

The Files API does this. It stores the file that you upload and returns a file ID, a short string that names the stored file. It suits an image that is large or that goes in many of your requests. Open the file with `"rb"` and upload it once, where `client` is your Claude API client in Python:

```python
with open("vision-example.jpg", "rb") as f:
    uploaded = client.files.upload(
        file=("vision-example.jpg", f, "image/jpeg"),
    )
```

The file ID is `uploaded.id`. Later requests send that ID in the image block's `source` in place of the image.